**Looping over every Slack channel to attach the same Claude Tag Bundle feels silly. Is there a single call for everyone?**

Attach the Bundle, your named set of access for Claude, to the workspace. Get the workspace's `slws_` ID from List Slack Workspaces and send it as a Slack workspace target. In the Python SDK:

```python
client = anthropic.Anthropic()

target = client.beta.organization.claude_tag.bundles.targets.create(
    "capp_011CZkZjLP1cWxj5EtMmdgbq",
    target={
        "type": "slack_workspace",
        "slack_workspace_id": "slws_011CZkZnWa7xPc3uJfZe5LgT",
    },
)
```

The Bundle then reaches the workspace's channels too, public ones included. Channel members can use a Bundle through Claude, so a sensitive one should be attached only to private channels. This call needs `write:claude_tag`, and the Claude Tag API is a beta restricted to Claude Enterprise organizations.